Every morning Diego copies design specs from the office file share onto his laptop, just so Claude Code stops asking permission to read them. The copies go stale by lunch.

He can skip the copying by giving the share a local path first. Claude Code prompts separately for reads from network paths (UNC paths on Windows, `/net` automount paths on macOS and Linux), and files read through a local path avoid that prompt.

On Windows, map the share to a drive letter and pass that drive with `--add-dir` when launching Claude Code. For a share mapped to `Z:`, run this in PowerShell:

```powershell
claude --add-dir Z:\
```

On macOS and Linux, mount the share at a local path, for example a directory under `/mnt` or `/Volumes`, and have Claude read the files from there.